**Q: I'm troubleshooting runner spawning in the Claude Code self-hosted orchestrator. Can it save details per request? If so, I might leave that on permanently.**

It can write them to disk, but don't leave that on. Start the orchestrator, the optional process that launches on-demand runners through your `spawn-runner` hook, with `--debug-dir <path>`. It then writes debug files for each spawn request. The flag is unset by default, so you have to supply a path to get the files.

`--debug-dir` is meant for debugging only and shouldn't be set in production, so remove it once you've finished investigating. Self-hosted environments, which the orchestrator belongs to, are in public beta on Team and Enterprise plans.